**Q: Can something external, like a failed CI run or a Telegram message, trigger my local Claude Code session?**

Yes, that's what Channels do. Channels are the Claude Code feature that pushes events from outside into a session, and Claude runs in the CLI on your own machine when you use them. The events can come from a chat app such as Telegram or Discord, or from a server that you run yourself.

They're best for reacting to external events, with CI failures and chat messages as typical examples. Setup takes one of two forms: install a channel plugin, or build your own channel.